No payment, no sign-up and no account: these are the access terms that one Claude marketplace listing gives for looking up official French company data from the Registre National des Entreprises (RNE). The French text invites users to consult the data "gratuitement", that is, for free. The plugin making this claim is Contract-Factory — Sociétés & SIREN, provided by the French company-formation platform Contract-Factory.